An online-course company generates practice quizzes with the Claude API on managed Kubernetes from a small regional hosting provider. Its developer has only seen keyless-login instructions for the three big clouds and assumes this host is left out.

It isn't. Workload Identity Federation (WIF) relies on a mechanism native to Kubernetes: the pod gets a projected service account token, and the cluster API server acts as the OIDC issuer. Every Kubernetes distribution uses it.

What differs is where the issuer URL comes from. AWS EKS, Google Cloud GKE and Azure AKS have a provider-managed issuer URL, and each has its own WIF guide. Any other distribution or managed provider follows the general Kubernetes setup with the URL the cluster reports:

```bash
kubectl get --raw /.well-known/openid-configuration | jq -r .issuer
```

A cluster running SPIRE is the exception, since its issuer is the SPIRE OIDC Discovery Provider.